Elif maintains a payments service on GitLab and wants it scanned for vulnerabilities. The address saved in her notes has capital letters, her user name and a port number in it, and she is unsure whether to paste it as it is.

Claude Security, in beta for Claude Enterprise plans, connects to Git providers other than GitHub, such as GitLab, Azure DevOps and Bitbucket, with two inputs: the repository's https address and an auth token that can read the repository. The address has a required form. It must be in lower case, with no user name, password, query or port:

```
https://gitlab.com/group/project
```

Elif rewrites her address to match that shape and enters the token alongside it. The Claude GitHub App plays no part here, since it is the method for GitHub.com and GitHub Enterprise Server repositories.